# Worked example: finishing a rate limiter in Claude Code

A developer has built a rate limiter with Claude Code from a written plan, `SPEC.md`, in a TypeScript repo that uses pnpm. Two things have to be true before the work counts as done: the code compiles, and it matches the plan.

**Step 1: make the typecheck mandatory.** A `Stop` hook is a command that Claude Code runs whenever Claude tries to end its turn. This one goes in `.claude/settings.json`:

```json
{
  "hooks": {
    "Stop": [
      {
        "hooks": [
          { "type": "command", "command": "pnpm tsc --noEmit 1>&2 || exit 2" }
        ]
      }
    ]
  }
}
```

When `tsc` fails, the command exits with code 2, and that code is what blocks the stop. The `1>&2` sends the compiler output to stderr, because stderr is what Claude receives as the reason it can't finish yet. The block has a ceiling: after eight blocked stops in a row with no tool call between them, Claude Code overrides the next block and ends the turn. Setting `CLAUDE_CODE_STOP_HOOK_BLOCK_CAP` raises that cap.

**Step 2: review against the plan.** A passing typecheck says nothing about missing requirements. The developer wants the diff compared with the spec, which is a different job from a general bug hunt, so they write the review prompt by hand:

```text
use a subagent to review the rate limiter diff against SPEC.md, check every requirement is implemented and the listed edge cases have tests, report gaps that affect correctness and skip style
```

The final two words stay in. A reviewer told to find problems will always come back with something, and a developer who fixes every finding ends up with extra abstraction layers and tests for cases that can't happen.